**Q: I've run my Etsy shop for years and want to measure it against three rivals at once. I gather Competitor Shop Tracker for Etsy can take more than one competitor in a comparison. Correct?**

Correct. The `compare-etsy-shops` skill in Competitor Shop Tracker for Etsy, a plugin in the Claude marketplace, compares an Etsy shop with one or more competitors. The plugin's listing names four grounds for the comparison: public figures, most viewed listings, prices and categories. A skill here is one of the plugin's named tasks, each with a description of when it applies. This one is meant for when a seller asks to analyze a shop, compare shops or find competitors, so a request to set your shop beside three rivals fits it.